**Where an MCP request carries protocol version and client details**

The protocol version, client information and client capabilities travel as metadata on Model Context Protocol (MCP) requests. Their keys are `io.modelcontextprotocol/protocolVersion`, `io.modelcontextprotocol/clientInfo` and `io.modelcontextprotocol/clientCapabilities`. A client asking for autocompletion suggestions with `completion/complete` cannot send only `ref` and `argument`, because version 2026-07-28 of MCP says that all requests MUST carry the required metadata fields. The place for this request metadata is `_meta`.